Leila edits a community newsletter and wants to hear automatically whenever a contributor changes the shared draft in Google Drive. Her helper program runs on a laptop that cannot be reached from the internet. She also wants to see how the draft has been tagged.

The Google Drive API v3 offers `POST /files/{fileId}/watch`, which subscribes to a file's changes through a push channel. The google-drive-api skill's reference (google-drive plugin, anthropics/claude-tag-plugins) attaches a condition: the call needs a publicly reachable webhook, an address that can receive the pushed notifications. Leila's laptop setup does not meet that condition, so she would need a public endpoint first.

Her second question has its own call, which lists the labels applied to a file. The two requests are:

```
POST /files/{fileId}/watch
GET /files/{fileId}/listLabels
```